**I changed the scope on my `ant` profile and nothing happened. Why?**

*I ran `ant profile set` to edit `scope`, but my requests still seem to have the old permissions.*

Editing the config is only half of the change. In the Anthropic CLI (`ant`), a profile is a named set of login settings and credentials, and its OAuth scope set is the list of permissions requested when you log in. You ask for scopes with `ant auth login --scope`, and the profile remembers them afterwards. `scope` is also a valid key for `ant profile set`, but like other config edits it doesn't alter credentials that were already issued. Run `ant auth login` again under that profile, and the new scope set takes effect:

```sh
ant auth login --profile <name>
```